**Execution stage (Agent Skills)**

Execution is the third and final stage of progressive disclosure, the process through which AI agents load Agent Skills. In this stage the agent follows the instructions it read from the skill's `SKILL.md` file. It may also execute code bundled with the skill or load files that the skill references, but both of these are optional and happen as needed.